A supervising attorney has an internal memo about a copyright takedown and twenty minutes to decide which cited cases to check first. The takedown skill in the ip-legal plugin of Anthropic's claude-for-legal repository gives her an order. It requires that any case or statutory citation, including those in internal memoranda around the notice, be verified on a legal research tool, and that each carry a tag showing where it came from: `[Westlaw]`, `[CourtListener]`, `[user provided]`, `[model knowledge — verify]` or `[web search — verify]`. Citations tagged `verify` get checked first, so she starts with the last two kinds. The skill also covers thin results. If a configured research tool returns little, Claude is told not to fill the gap silently from the web or from model knowledge, and to present options to the user instead.